A platform architect has a whiteboard, ten minutes, and a room of managers who assume that protecting an AI coding assistant means picking a well-behaved model. Anthropic's "The enterprise guide to securing coding agents" (November 23, 2026) offers her a picture with three components. At the center sits the model, which is probabilistic. Around it is the environment, which sets a hard ceiling. The third component is external checks, applied both to the inputs coming in and to the actions going out. Drawn this way, the model is only one part of the defense. The guide says that as agents do more, technical and security leaders must mitigate risks like prompt injection and privilege abuse with layered controls, and it names checked permissions and bounded environments as examples of those controls.